Scoping a solar installer's quoting assistant, a developer lists what she must build so that Claude Opus 5.5 can keep chatting while a shading simulation runs for several minutes. She needs to know which parts fall to her code.

With async tools on the Claude Messages API, her application owns four duties. It runs the simulation. It keeps track of which calls are running, because the API doesn't report that. It does the waiting, since the API keeps no connection open and measures no timeout. And it sends each result when it's ready: a `tool_result` block with `status: "running"` right after the call, then another `tool_result` block with the outcome.

If she would rather have Anthropic run the tool loop, the alternative is async tools in Claude Managed Agents.